**Why a yearly date is not enough for a nonprofit's AI rules**

Because AI changes quickly, a nonprofit's rules for using AI tools may need revising before the next scheduled review arrives. An organization that drafts its AI usage policy with Claude should therefore pair the calendar-based review with events that set off an earlier update, such as adopting a new AI tool or a change in regulations. This advice comes from Claude Academy's use case for nonprofit AI governance, titled "Generate an AI policy", where it appears as the tip "Build in policy review triggers."